A withdrawn program, whatever its level, appears only as a Withdrawn/Failed table row covering what happened, why and what the drug being mapped can learn. Pipeline programs at Level 1 or 2 receive a Pipeline table row and a paragraph: 2-3 sentences when late-stage, 1-2 when early-stage, or the group's paragraph when they sit in a Main rivals group row. At Level 3 or 4, a marketed drug gets a bullet of 1-2 sentences and a program in development gets one Pipeline row. These allotments come from the asset-comps synthesis phase in the `anthropics/life-sciences` repository.